A postdoc in a materials lab installs Anthropic's desktop app for research work and finds she cannot use it with her institute account, though a labmate used it last month. The institute's systems administrator, Wei, checks whether the app was switched off for everyone. The app is the standalone Claude Science desktop app, and the Claude Compliance API records changes to its organization-wide switch. Wei calls `GET /v1/compliance/activities`, opens the `updates` array of each `ClaudeOrganizationSettingsUpdated` activity, and looks for `claude_science_enabled`, the type for the setting that turns the app on or off for the organization.

```json
{"type": "claude_science_enabled", "previous_value": true, "current_value": false}
```

The before and after values, `previous_value` and `current_value`, are optional, and each is a boolean or null.